While an agent refactors a game studio's build scripts, a technical artist types two follow-ups. One is a correction the agent should see soon, and the other is an unrelated job that should wait. The tool's developer was about to write his own queue, but the TypeScript Agent SDK's `SDKUserMessage` has a `priority` field, with the values `"now"`, `"next"` and `"later"`, that controls when a message sent during a running turn reaches Claude.

The correction needs `'next'` or no `priority` at all. Claude reads it in the same turn, as soon as the tool calls it is running finish; if the turn ends first, the message starts the next turn. The unrelated job takes `'later'`, so Claude Code holds it until the turn ends and sends it as a new turn.

```typescript
const followUp: SDKUserMessage = {
  type: "user",
  message: { role: "user", content: "Afterwards, list unused textures" },
  parent_tool_use_id: null,
  priority: "later",
};
```